**`ToolResultContent.isError` (MCP)**

`isError` is an optional boolean on the Model Context Protocol (MCP) `ToolResultContent` interface, the block that returns a tool's result to the assistant in sampling. It states whether the tool use resulted in an error, and its default is false. When the field is true, the block's `content` typically describes the error that occurred. `ToolResultContent` is deprecated as of protocol version 2026-07-28 (SEP-2577) and remains in the specification for at least twelve months.